`client.messages.batches.results(batch.id)` yields the results of a Claude Message Batch in the Anthropic Python SDK. Collection code checks each one for `result.result.type == "succeeded"`, then reads the message from `result.result.message`. The message text is stored in a dict under `result.custom_id`, the identifier assigned when the request was built, so every output maps back to its request.

```python
results = {}
for result in client.messages.batches.results(batch.id):
    if result.result.type == "succeeded":
        msg = result.result.message
        results[result.custom_id] = next((b.text for b in msg.content if b.type == "text"), "")

for custom_id, classification in sorted(results.items()):
    print(f"{custom_id}: {classification}")
```